A release engineer at a logistics company has connected her coding assistant to the team chat tool, and she wants it to know where it may post and for what. Anthropic's guide "Using CLAUDE.md files: Customizing Claude Code for your codebase" (November 25, 2025) recommends describing a configured MCP server in CLAUDE.md, the project file that Claude Code loads into every conversation. MCP stands for Model Context Protocol, and MCP servers extend what Claude can do. The guide's sample entry is an illustration for a Slack server, with example values:

```
### Slack MCP
- Posts to #dev-notifications channel only
- Use for deployment notifications and build failures
- Do not use for individual PR updates (those go through GitHub webhooks)
- Rate limited to 10 messages per hour
```

Her own entry would state her channel, intended uses, excluded uses and rate limit.